`files-api-2025-04-14` is the beta header that older code sends when calling the Claude Files API, Anthropic's API for uploading files and referencing them in messages. The Files API is out of beta, so the header is no longer part of a current call. In the Anthropic C# SDK, version 12.41.0 or later, file operations go through `client.Files` with no beta header. Code that still sends `files-api-2025-04-14` should be migrated off it.

```csharp
using Anthropic;

AnthropicClient client = new();

// No beta header is set.
using var download = await client.Files.Download("file_011CNha8iCJcU1wXNR6q4V8w");
```